The `description` field in an Agent Skill's YAML frontmatter is the text Claude matches your request against when determining whether to trigger that Skill. For this reason it must state two things: what the Skill does and when to use it. The example below does the first in its opening sentence and the second in the sentence beginning "Use when".

```yaml
description: Extract text and tables from PDF files, fill forms, merge documents. Use when working with PDF files or when the user mentions PDFs, forms, or document extraction.
```